**`previous_memory_version_id`**

The `previous_memory_version_id` field belongs to the `claude_security_knowledge_document_deleted` activity in the Claude Compliance API feed (`GET /v1/compliance/activities`). That activity records the deletion of a knowledge document from a Claude Security scan project. The field is an optional, nullable string, such as "memver_...", that gives the document's current version at the time it was deleted and links the event to the document's version history. It is absent when it could not be confirmed which version was deleted.